Two time horizons, three months and five years, framed one company's forecast for autonomous knowledge work. Within three months of its Claude customer case study, users would drop in a folder, and the platform would orchestrate the analysis, split documents by category, run all the matrices (its multi-document analyses) and create the final report. In five years, AI would reach true autonomy as a partner working alongside humans. The nearer prediction came from Product Manager Divya Mehta, and both belong to Hebbia's vision of a fully autonomous AI knowledge worker.